A product designer is reviewing the questions Claude asks while tailoring a plugin for her studio. One asks which project tool the team uses, and she notices that none of the listed choices is a catch-all for an answer that isn't there. She wonders how anyone with an unlisted tool is meant to respond.

The omission is deliberate. The cowork-plugin-customizer skill from Anthropic's knowledge-work-plugins repository has Claude put its open questions through AskUserQuestion, and the skill notes that this tool always includes a Skip button and a free-text input box for custom answers. Because those two ways out are already there, the skill tells Claude not to include `None` or `Other` as options. Someone whose tool isn't listed types its name into the free-text box, and someone with no answer presses Skip.